Client-side compaction and the compaction API both manage conversation context on Claude Platform by summarizing it, but they run in different places. The client-side form was added to the Python and TypeScript SDKs on November 24, 2025, and it summarized context automatically when an application used `tool_runner`. The compaction API followed in beta on February 5, 2026. It performed the summarization on the server, was available on Claude Opus 4.6, and allowed effectively infinite conversations.